**Questions and Answers: Safety Review and Quality Terms in the NIH/FDA Protocol Template**

These questions concern definitions in the Phase 2 and 3 protocol template included with the clinical-trial-protocol skill in Anthropic's anthropics/healthcare GitHub repository.

*Does a safety assessment committee decide what gets reported under an IND?*

The committee, a group chosen by the sponsor, makes a recommendation. According to the FDA Draft Guidance for Industry "Safety Assessment for IND Safety Reporting," which the template quotes, that recommendation helps the sponsor determine whether an event or group of events meets the criteria for Investigational New Drug (IND) safety reporting. The draft guidance describes reviewing and recommending as the committee's primary role.

*How often should the committee review safety information?*

The quoted draft guidance says important safety information should be reviewed "on a regular basis, with additional reviews as needed."

*Where do the template's definitions of quality assurance and quality control come from?*

Both come from ICH E6, the International Conference on Harmonisation's guidance on Good Clinical Practice (GCP). Quality assurance is taken from Section 1.46 and quality control from Section 1.47.

*What does quality assurance cover?*

It covers every planned and systematic action established to ensure two things. The trial must be performed in compliance with ICH GCP and the applicable regulatory requirements, and its data must be generated, documented (recorded) and reported in compliance with them as well.

*Is quality control separate from quality assurance?*

Section 1.47 treats it as part of the same system. Its wording is "The operational techniques and activities undertaken within the quality assurance system to verify that the requirements for quality of the trial-related activities have been fulfilled."